**As someone who has administered Zoom Phone for a while, what call-blocking, outbound calling and policy controls come with the classic `phone:master` scope?**

The Zoom plugin for Claude (anthropics/knowledge-work-plugins) lists several in its classic OAuth scopes reference. `phone:master` views and manages all sub accounts' Zoom Phone information, and for blocking it covers "Create a blocked list", "List blocked lists" and an extension's inbound block rules. Outbound calling countries or regions can be updated at both account and user level. Outbound calling exception rules can be managed at user, site and common area level. The scope also lets an app work with the phone numbers used for customized outbound caller ID, manage monitoring groups and phone roles, and call "Update account policy" and "Update user policy".